Two of the eight platforms that support Claude's computer use tool leave out the same pair of models in their availability lists: Microsoft Foundry (hosted on Azure) and Amazon Bedrock, which is separate from Amazon Bedrock (bedrock-runtime). The other six offer desktop control with the pair outside beta: bedrock-runtime, Claude Platform on AWS, Microsoft Foundry (hosted on Anthropic), the Claude API, and the Anthropic managed and Google managed versions of Claude Models on Google Cloud. The pair is Claude Opus 5.6 and Claude Fable 5.2.